Who runs the function when a Claude API response contains a tool call? In a Python application, that job can be delegated to the Anthropic Python SDK. Its beta `client.beta.messages.tool_runner()` sends one API request per iteration, calls a supplied tool if the response asks for it, and delivers the tool's result to the model in the next iteration. The application's part is to iterate with `for message in runner:`.

```python
from anthropic import Anthropic, beta_tool

client = Anthropic()


@beta_tool
def reverse_text(text: str) -> str:
    """Reverse a string.

    Args:
        text: The string to reverse
    """
    return text[::-1]


runner = client.beta.messages.tool_runner(
    max_tokens=1024,
    model="claude-opus-5-6",
    tools=[reverse_text],
    messages=[{"role": "user", "content": "Reverse the word 'platform'."}],
)
for message in runner:
    print(message)
```